**Q: Can I see how much of our usage falls in the long-context pricing tier?**

Group by `context_window` on the Claude API's beta usage analytics endpoint:

```
GET /v1/organizations/analytics/usage?starting_at=2026-03-01T00:00:00Z&group_by[]=context_window
```

The `group.context_window` field gives the context-window pricing tier of the usage, and it has two values: `0-200k` and `200k-1M`. The `200k-1M` row is the one you want.

The field is null unless `context_window` is in `group_by[]`. Even when you group by it, a row can be null because that usage has no context-window tier, with code execution as one example. Don't fold a null row into either tier when you add things up.